A spinner or similar indicator supplied by the app should stay on screen until Claude's first status line comes in, since a thinking block may deliver several lines or none. Once a line arrives, the app displays it and doesn't parse it: code that depends on particular words, a particular count or a particular language can break, because all three can change. Both cautions apply to thinking titles, the beta Claude Messages API feature enabled by `display: "titles"` on a streamed request.